To have Claude act on a team's behalf and post results in Slack, the team gives it access to tools and data. Skills and instructions then shape how it works in each channel, and Claude can deliver its output directly in the thread in whatever format the team needs. These options are part of Claude Tag from Anthropic.